The Content Mapping Reference, a file of the pitch-deck skill in the Pitch Agent plugin of Anthropic's anthropics/financial-services repository, lists typical data requirements for common pitch deck slide types. Market definition slides and market sizing/TAM (total addressable market) slides are among them. The lists come with a caution in the file's own words: "Your specific template may vary—always follow the template's actual structure."